**Who can cap spending on Claude Enterprise?**

*Need to put a cap on our Claude Enterprise usage costs. Who's allowed to, and does our plan type matter?*

The feature is called spend limits, and you configure it in Organization settings > Usage. Three kinds of people can set them: Owners, Primary Owners, and anyone in a custom role that has the Billing permission set to "Can manage".

Plan type doesn't affect availability. Spend limits exist on self-serve Enterprise plans, where usage is prepaid in credits, and on sales-assisted Enterprise plans, where usage is invoiced monthly in arrears. If you don't hold one of those roles, ask someone who does to set the limits that manage your organization's consumption.